Staff at a design agency keep sending their IT administrator, Renee, the same screenshot: "Access blocked: your institution's admin needs to review Claude for Google Drive." They are trying to link their work accounts to Claude's Google Workspace connectors. When an organization uses Google Workspace and the connectors aren't working, the Google Workspace admin may need to allow Claude as a trusted application. As that admin, Renee does the following:

1. Navigate to Security > Access and data control > API controls > Manage third-party app access.
2. Click "Add app," then select "OAuth App Name."
3. Search for "Claude" and set it as "Trusted."
4. Wait approximately 15 minutes for Google's policy to propagate.

After that wait, her colleagues try connecting again.